**New to thinking on the Claude API. Does it eat into `max_tokens`, and is it charged as input or output?**

That depends on which request produced the thinking. Reasoning that Claude generates in the current request counts toward `max_tokens`, occupies the context window and is billed as output.

Thinking you send back from before is treated differently. It no longer counts toward `max_tokens`, yet it still occupies the context window, and you pay for it as input. Two cases fall under this rule:

- thinking from earlier requests of the turn in progress, such as previous steps of a tool loop
- thinking from earlier turns, on a model that keeps it, such as Claude Opus 5.5 or Claude Sonnet 4.6